**Q: I just inherited admin duties. We have a Claude Team plan and a Claude Console organization. How can I tell whether Console is already hooked into our SSO?**

Try opening platform.claude.com/settings/identity. If you can access that page, your Console organization is already linked to the parent organization (the entity that stores shared single sign-on, or SSO, settings), and SSO is already configured. The same check applies to companies on an Enterprise plan. If the page isn't accessible, an Owner on your Team or Enterprise plan can initiate a merge, which links the Console organization to that plan's parent organization and to its existing SSO configuration.